`issuer_url` is the required URL of an OpenID Connect issuer in an `auth.issuers` entry, the single sign-on configuration of a self-hosted Claude Managed Agents server. Write it exactly as it appears in the `iss` claim of the issuer's tokens. The server fetches signing keys from this host and from the `jwks_uri` host that the issuer's discovery document names. If your network limits outbound connections, admit both of those hosts.